A reader of the sample reply to archiving a vault credential can see which MCP server URL the credential is tied to and what kind of authentication it uses, but not the secret, since the Claude API never returns sensitive fields. The URL shown is `https://example-server.modelcontextprotocol.io/sse`, under the key `mcp_server_url`, and the kind is `"type": "static_bearer"`. Both keys sit inside the `auth` object in the example response of the beta Archive a Credential endpoint.